**Quick check while I read through the Claude Compliance API docs: `UserListResponse` is the object that describes user members, right? Not something about the organization's own details?**

That's right. The organization Users reference of the Claude API's Compliance API describes `UserListResponse` as an object holding "User member information for compliance responses." Its subject is the people who are members, not the organization itself. The object is documented under the heading "User List Response" on the same Users page as the "List organization users" endpoint, `GET /v1/compliance/organizations/{org_uuid}/users`, which lists an organization's current user members.